# Pull request description: put a pooler in front of PostgreSQL for self-hosted Claude Managed Agents

## Summary

Our self-hosted Claude Managed Agents servers run on Kubernetes with `store.backend: postgres`. This change points `store.database_url` at a connection pooler in transaction mode and moves schema migrations to their own database role.

## Changes

1. **Listening connection goes direct.** Each server listens for notifications on one connection, which a pooler in transaction mode can't carry. `store.listen_database_url` falls back to `store.database_url` when unset, so it would have followed the main string to the pooler. It now names the database itself.
2. **Migration connection goes direct.** The server's `migrate` command has the same restriction and the same fallback, so `store.migrate_database_url` gets a direct string that uses the migration role.
3. **Grants for the server role.** Because a different role now runs `migrate`, each migration must grant the servers' role the privileges that it needs. Outside Kubernetes, `store.migrate_grant_to` (`CMA_STORE__MIGRATE_GRANT_TO`) names that role. On Kubernetes the Helm chart's `migrate.grantTo` value is used instead:

```yaml
migrate:
  grantTo: cma_app
server:
  config:
    store:
      backend: postgres
      pool_max_conns: 12
```

4. **Smaller pools.** `store.pool_max_conns` drops from its default of `24` to `12`. The number limits one server's pool, and the lowest allowed value is `4`.

## Not changed

`store.control_database_url` stays unset. It is the string for the server's own upkeep connections, such as its heartbeat, and it therefore keeps the value of `store.database_url`. We can set `CMA_STORE__CONTROL_DATABASE_URL` later to route those connections separately.